Merged pull requests (PRs) more than doubled from June to September on one Anthropic codebase, and the share needing a revert dropped by more than 40%, according to the December 17, 2026 article "The path to an AI-native SDLC". The target the team had set was that most PRs would merge with no more than one person involved, the author included, and with no rise in reverts or incidents. Both the codebase and the target belonged to the Claude Code team.